Indexing status, performance data and optimization suggestions are what a user adds to the Rampify plugin for Claude by connecting Google Search Console. Making that connection is a choice, not a requirement: Rampify's Claude marketplace listing calls it optional, so the plugin can be used for SEO and AI search visibility work without linking Search Console.